**When will a newly created cron job run? (TypeScript Agent SDK)**

To display the time a new scheduled job is set to run, an app on the Claude TypeScript Agent SDK has no need to work out jitter (the offset added to a run's timing), because the creation result can supply a time with jitter applied. The value is a number in epoch milliseconds. It is optional, and both SDK v0.3.299 or later and Claude Code v2.1.299 or later are required for it. Look for `nextFireAt` in the output of `CronCreate`.

```typescript
function nextRun(job: { nextFireAt?: number }) {
  return job.nextFireAt === undefined ? undefined : new Date(job.nextFireAt);
}
```